**Building a catalog of an organization's roles**

A role catalog needs each role's ID, name, description and timestamps, as in this record:

```json
{
  "id": "rbac_role_01N2pQrS8tUvWxYz5AbCdEfGh",
  "name": "Compliance Reviewer",
  "description": "Read-only access to chat and project content for legal review.",
  "created_at": "2025-06-01T10:00:00Z",
  "updated_at": "2025-06-15T14:30:00Z"
}
```

Such records arrive in pages, inside `data`, one organization per request. Send a Compliance Access Key holding `read:compliance_org_data` in `x-api-key`, plus `anthropic-version: 2026-10-21`, to `GET /v1/compliance/organizations/{org_uuid}/roles`. The Claude Compliance API calls this List Compliance Roles; refreshing a single entry by ID is the job of Get Compliance Role.